**Tone of voice in applying-brand-guidelines**

The `applying-brand-guidelines` example skill in Anthropic's claude-cookbooks repository describes its tone of voice with four qualities. Professional means formal but approachable. Clear means avoiding jargon and using simple language. Active means active voice and action-oriented writing. Positive means focusing on solutions and benefits. The skill also supplies standard phrases for its sample company, such as the opening "At Acme Corporation, we..." and the closing "Thank you for your continued partnership."